**Performance Benchmarks in the Email-Sequence Skill**

Anthropic's Marketing plugin, published in the anthropics/knowledge-work-plugins repository on GitHub, contains a skill called email-sequence that designs and drafts multi-email campaigns. One step of its process tells Claude to supply expected benchmarks for the type of sequence being built, so that the user has figures to set targets against. When the user has described their industry and audience, Claude is told to adjust the figures to that context.

The skill tabulates four metrics across four sequence types:

| Metric | Onboarding | Lead Nurture | Re-engagement | Win-back |
|---|---|---|---|---|
| Open rate | 50-70% | 20-30% | 15-25% | 15-20% |
| Click-through rate | 10-20% | 3-7% | 2-5% | 2-4% |
| Conversion rate | 15-30% | 2-5% | 3-8% | 1-3% |
| Unsubscribe rate | <0.5% | <0.5% | 1-2% | 1-3% |

Onboarding has the highest expected opens, clicks and conversions. Lead nurture shares its unsubscribe figure of under 0.5%, but its conversion range is only 2-5%. Re-engagement is expected to get fewer opens than lead nurture (15-25% against 20-30%), yet its conversion range of 3-8% is higher. Win-back has the lowest conversion range and the highest top figure for unsubscribes, 3%.

The skill also has Claude list the metrics to track. The first is the primary conversion metric for the sequence. For each individual email, the user follows open rate, click-through rate (CTR) and unsubscribe rate. For the sequence as a whole, the user follows overall conversion rate, time to conversion and drop-off points. Claude also recommends a review cadence, and the skill's example wording is "Review performance weekly for the first month, then monthly".